**Who turns a termination signal into a clean stop?**

Responsibility for a clean stop lies with the program that embeds a self-hosted Claude Managed Agents worker. Cancellation still uploads changed memory files, so SIGTERM and SIGINT should each trigger it. In Go, `signal.NotifyContext(ctx, os.Interrupt, syscall.SIGTERM)` yields a context that gets cancelled. Python cancels the task running `run()` or `handle_item()`. TypeScript aborts the worker's `signal`:

```typescript
process.once("SIGTERM", () => controller.abort());
process.once("SIGINT", () => controller.abort());
```

This wiring can't be skipped, because the SDK's `EnvironmentWorker` installs no signal handlers of its own.